**AWS files in an unusual place**

On Yuki's data engineering team, the AWS config and credentials files live in a custom folder, and the `aws` program is installed at a path of the team's choosing. Yuki was about to copy the files back to the default folder so that Claude could use them.

Copying is unnecessary. The AWS profile method, which connects Claude Desktop on 3P (19.9903.0 or later) to Claude Platform on AWS with **Credential kind** set to **Cloud vendor profile**, has fields for both locations. Besides **Workspace region** and **Workspace ID**, it needs **AWS profile name** (`inferenceBedrockProfile`), the profile's name. Two fields are optional. **AWS config directory** (`inferenceBedrockAwsDir`) names the folder with the AWS config and credentials files, if it isn't `~/.aws`. **AWS CLI path** (`inferenceBedrockAwsCliPath`) holds the absolute path of the `aws` executable. Yuki fills in all three and adds a model under **Models**.